Elena, a sales operations lead, copies the region label `EMEA-old` from an existing Claude project onto a new one, and the request fails with HTTP 400 and `tag_value_archived`. The older project still shows that value, which makes the failure look odd.

Update Project Tags, the Claude Admin API endpoint in beta for eligible Claude Enterprise organizations, returns this code when the tag key takes any value except the archived values on its list, and the value sent is one of those archived ones. Only a project that already has the archived value can keep it, which explains why the older project still displays `EMEA-old` while the new one is refused. Elena should choose a different value for the new project, for example:

```json
{"tags": {"region": "EMEA"}}
```